A solo developer of a restaurant menu-description writer saves each chain's long-lived Claude renewal credential in an environment variable, like a password that never changes. The first renewal succeeds, and the connection breaks on the next one, an hour later.

Refresh tokens in Claude Platform OAuth (beta) work once. Each refresh returns a new `refresh_token` that replaces the one sent, so the app needs writable storage and must save the new value every time. The `POST` to `https://auth.claude.com/v1/oauth/token` carries this body:

```json
{
  "grant_type": "refresh_token",
  "refresh_token": "<latest refresh token>",
  "client_id": "<client ID>",
  "client_assertion_type": "urn:ietf:params:oauth:client-assertion-type:jwt-bearer",
  "client_assertion": "<JWT from your identity provider>"
}
```

There is no `scope` field, on purpose. For a `billing:attribution` connection, which bills the customer's Claude organization, a refresh must not send `scope`; doing so returns `invalid_scope`.